**One session without the browser**

Tomás, a freelance developer, keeps his browser connected to Claude Code automatically because most of his work is on client storefronts. This afternoon he is refactoring a command-line script that never touches a web page. His habit has been to switch the automatic connection off, do the job, and switch it back on, and he sometimes forgets the last step.

Claude Code has a flag for this case. In his terminal, Tomás runs:

```bash
claude --no-chrome
```

That starts a single Claude Code CLI session without Chrome and leaves the **Enabled by default** setting on. That setting connects Claude Code to the Claude in Chrome extension without the `--chrome` flag, and it increases context usage because the browser tools stay loaded. Since `--no-chrome` covers only one session, Tomás's next plain `claude` launch connects to Chrome as usual.